**How does my app find out what a Claude Managed Agents session is doing?**

You have three options, and they suit different needs.

1. Streaming: `GET /v1/sessions/{id}/events/stream` sends events in real time as Server-Sent Events (SSE).
2. Polling: `GET /v1/sessions/{id}/events` returns a paginated list of the session's events whenever you ask for it.
3. Webhooks: Anthropic POSTs session state transitions to an HTTPS endpoint that you host.

With the first two, your code makes the request and gets the events back. With webhooks, Anthropic initiates the call. Note that the streaming and polling paths differ only by the `/stream` suffix, so check which one you are calling.